According to the `/review-contract` skill in Anthropic's legal plugin, indemnification for "any breach" is too broad, since it essentially converts the liability cap into uncapped liability. The skill lists three more common indemnification issues for Claude to watch for: a unilateral indemnity for IP infringement when both parties contribute IP, no right to control the defense of claims, and indemnification obligations that survive termination indefinitely.